# Decision guide: form mode, URL mode or MCP authorization?

A Model Context Protocol (MCP) server that needs something from a user can use elicitation, which asks through the client and has two modes. This guide covers the 2026-07-28 specification.

**One plain value is needed.** Choose form mode, in which the data passes through the client. For a GitHub username, send `elicitation/create` with `"mode": "form"`, the message "Please provide your GitHub username", and a schema with a single required string:

```json
{
  "type": "object",
  "properties": { "name": { "type": "string" } },
  "required": ["name"]
}
```

The client's answer is `{"action": "accept", "content": {"name": "octocat"}}`.

**Several related values are needed.** Form mode handles this in one request too. A contact `requestedSchema` can list `name` as a string, `email` as a string with `"format": "email"`, and `age` as a number with `"minimum": 18`, give each a `description`, and set `"required": ["name", "email"]`. An accepted reply returns `content` such as `{"name": "Monalisa Octocat", "email": "octocat@github.com", "age": 30}`.

**The interaction must stay out of the client.** Choose URL mode, which points the user to an external URL. Auth flows, payment processing and other sensitive or secure operations depend on it. It fits when the server has to obtain sensitive information, or third-party authorization, on the user's behalf. URL mode arrived in the `2025-11-25` version of the specification, and future protocol revisions may change its design and implementation.

**The client needs access to the MCP server itself.** URL mode elicitation is the wrong tool here. Authorizing the MCP client to reach the MCP server is the job of MCP authorization.

Whichever mode is chosen, a server must not send it to a client that does not support that mode.